**Claude Tag error: "This token endpoint is already connected in the bundle"**

"This token endpoint is already connected in the bundle" is a message that Claude Tag's **Federated agent access** page shows while an admin connects an authorization server. It means the server already has its one connection, held in an access bundle. A second connection isn't the way forward. The admin instead takes the bundle that already holds the server and applies it to the places where the server is needed, since Claude uses a connection in the channels where its bundle applies.